**Q: Same assertion from Claude Managed Agents hits my token endpoint twice. Valid signature, not expired. Issue a second token?**

No. Each workload authorization grant (beta, available by request), the short-lived JWT that identifies an agent, carries a unique ID in its `jti` claim, such as `K7QZ3M2XVBN4WJ5RT6YHCD2PLE`. The replay check asks whether your authorization server has already accepted a grant with that `jti`. If it has, issue no token and return a standard OAuth error such as `invalid_grant`.

This means your server needs a record of the `jti` values it has accepted. Legitimate renewals don't depend on reuse, because Anthropic signs a new grant when it renews a token.